A teacher who ignores a migration notice loses the account: it closes when the 30-day deadline arrives, and both account and data are deleted according to Anthropic's data retention practices. The alternatives are starting fresh or bringing over what can be moved, which isn't everything. The notice goes to all existing Claude accounts on the domain, individual Claude for Teachers accounts among them, after the admin of a Claude for Teachers organization clicks "Migrate accounts" with its domains.